# Self-test: true or false on AWS tokens for Claude API federation

Workload Identity Federation (WIF) lets AWS workloads exchange a signed identity token for access to the Claude API. The token comes either from AWS STS or, inside an EKS pod, from a Kubernetes service-account projection. Judge each statement, then read the answer.

**1. Two EKS clusters share one OIDC issuer URL.**
False. The issuer is unique to each cluster, and that URL is what you register as the federation issuer. Running `aws eks describe-cluster --name <cluster-name> --query "cluster.identity.oidc.issuer" --output text` prints a value such as `https://oidc.eks.us-west-2.amazonaws.com/id/6FA42E7BFDE8549CB...`.

**2. The file at `AWS_WEB_IDENTITY_TOKEN_FILE` is the right token for the Anthropic exchange.**
False. That is the IAM roles for service accounts (IRSA) token, which the EKS pod identity webhook projects automatically when a ServiceAccount carries the `eks.amazonaws.com/role-arn` annotation. It has `aud: sts.amazonaws.com` and is meant for AWS role assumption and AWS API calls. Anthropic's exchange needs a second token with `audience: https://api.anthropic.com`, mounted at a dedicated path.

**3. The `sub` claim of the projected Anthropic-audience token names a Kubernetes service account.**
True. It follows `system:serviceaccount:<namespace>:<service-account-name>`, as in `system:serviceaccount:inference:inference-worker`. The token is a JWT that the cluster's OIDC issuer signs and names in `iss`. The `serviceAccountToken` projection supplies `aud` as `https://api.anthropic.com`. The other claims are `exp`, `iat`, `jti` and `kubernetes.io`, which holds the namespace and the service account's name and uid.

**4. On the STS path, a nearly identical issuer URL is close enough.**
False. The AWS account's STS issuer URL and the registered `issuer_url` must match exactly. An `iss` mismatch is the most common AWS-side cause of a failed exchange.